**Score, price and cause: three checks on one change**

An accuracy floor of 43 out of 57 held-out tasks, a cost gate of $0.1208 and a visible mechanism were the tests. Claude Opus 5 at `low` effort met them together on tau2-bench retail: runs of 42 and 46 averaged 44.0, mean cost came to $0.1187, and output tokens dropped 34% while the call count stayed flat. Three confirming runs after the search reached 77.8%, where default effort had scored 76.0%. The decision to keep the change came from Anthropic's first search with the Claude API skill's `hillclimb` command.